# Playgrounds: Building a Prompt Through a Visual Interface

The Playground plugin lives at `plugins/playground` in Anthropic's claude-plugins-official repository on GitHub, under the `/plugins` folder that holds internal plugins developed and maintained by Anthropic. It creates interactive HTML playgrounds. These are self-contained, single-file explorers in which a user configures something visually through controls, sees a live preview, and copies out a prompt.

## Anatomy of a playground

In this plugin, the word "playground" means one self-contained HTML file divided into three parts. Interactive controls occupy one side. A live preview occupies the other side. Along the bottom sits the prompt output, which comes with a copy button.

## How the parts work together

The layout follows the order in which a person uses it. The user adjusts the controls, explores the result visually, and then copies the generated prompt back into Claude. The prompt is therefore what the user carries out of the playground and into the conversation, while the controls and the preview are the means of arriving at it.

## The problem it addresses

According to the plugin's README, the Playground plugin is meant for cases where a user asks for an interactive playground, explorer, or visual tool for a topic. The README singles out one situation in particular: "when the input space is large, visual, or structural and hard to express as plain text." In such cases the user works through controls and a preview first, and the playground generates the text that goes to Claude.